On Amazon Bedrock, a regional water-testing lab runs a tool that turns field readings into summaries. The developer wants to move it to Claude Opus 5.6 with nothing retained and isn't sure whose approval counts.

Claude Opus 5.6 is a Covered Model, meaning it requires 30-day data retention unless the organization qualifies to use it with zero data retention. An organization that uses Claude through a cloud provider asks its account team whether it can use the model there with zero data retention. On Amazon Bedrock, AWS can also confirm eligibility.

Unless Anthropic has confirmed that the lab is eligible, the tool should use Claude Opus 5.6 with 30-day retention. On Amazon Bedrock, the retained data stays within the cloud provider's environment, and the platform's own documentation gives the enablement steps.